Every new hire on a hotel group's analytics team makes the same errors in the first month: bookings land on the wrong day, empty values vanish from totals, and last year's room rates get read from a table that holds only today's. The team's manager wants Claude warned about these traps too.

The data-context-extractor skill in Anthropic's Data Analyst plugin has a core question for this, labeled common gotchas: "What mistakes do new analysts typically make with this data?" Claude is to listen for four kinds of answer: confusing column names, timezone issues, NULL handling quirks, and historical vs current state tables, meaning tables that keep past values as opposed to those holding only the present state. The hotel team's three errors match the last three items. The question is asked during Bootstrap Mode's interview, after schema discovery.